`anthropic-beta: managed-agents-2026-04-01` is sent on just one of the three `/v1/files` calls used with Claude Managed Agents over cURL: the session-scoped listing.

```bash
curl "https://api.anthropic.com/v1/files?scope_id=$SESSION_ID" \
  -H "x-api-key: $ANTHROPIC_API_KEY" \
  -H "anthropic-version: 2026-10-21" \
  -H "anthropic-beta: managed-agents-2026-04-01"
```

The upload, `POST /v1/files`, goes without a beta header. So does the download, `GET /v1/files/$FILE_ID/content`. What all three calls have in common is `x-api-key` and `anthropic-version: 2026-10-21`.